**Q: I switched models in Claude Code and the to-do tracking tools seem to have vanished. What decides whether I get them, and can I bring them back?**

The model you are using decides it. Claude Code 2.1.268 changed the task-tracking tools (TaskCreate, TaskGet, TaskUpdate, TaskList and TodoWrite) so that they are offered only on Claude 3.x, Opus 4.0–4.7, Sonnet 4.0–4.6 and Haiku 4.5. A model outside that list does not get them unless you ask. To enable them on any other model, set this environment variable:

```bash
CLAUDE_CODE_ENABLE_TODO_TOOLS=1
```